`/pdf-viewer:sign`, the command of Anthropic's PDF Viewer plugin that places a signature image on a PDF, opens its workflow by getting that image. It tells Claude to ask the user for a local file path to a PNG or JPG of their signature or initials. When the user has no such file, Claude is instructed to suggest that they create one and save it to a known path.